Claude Code serves Wiz's engineers in several roles, according to Anthropic's customer story about the cloud security company. They use it to understand unfamiliar code, review code, and plan architecture and features. Individual developers run multiple instances at once on separate features, and some have moved away from traditional IDEs entirely. The team built custom MCP connectors for its monitoring systems so that Claude Code can help detect and debug issues in production and test environments. At the time of the story, it was also building a Claude-powered agent to monitor production code, detect bugs and anomalies, and surface issues before they escalate.